**Max URL length for an elicitation link in Claude chat?**

The limit is 8 KiB, and Claude refuses a longer link. This covers link requests in Model Context Protocol (MCP) elicitation on specification version 2026-07-28, where a remote server asks the person to open a URL in their browser during a tool call. When Claude refuses a link in a chat conversation, the person can decline but can't continue.

Length is one of several rules. The address should use `https`, carry no user name or password, and have an ASCII host name in which no label starts with `xn--`. Don't link to an Anthropic site, since chat refuses claude.ai, claude.com, and some others.